Before publishing, a developer wants her plugin's TypeScript checked for type mistakes, and she wants her build pipeline to stop when one turns up.

The command `claude plugin validate` covers this from Claude Code 2.1.323, which added type checking of a plugin's TypeScript hooks module. Each finding is reported as a warning. With `--strict`, validation fails on a finding, which is the behavior her pipeline needs:

```bash
claude plugin validate --strict
```

That release extended the command in a second way, for authors of mods. A mod's `engine.create` hook can add, withhold or replace `$` nouns, and `claude plugin validate` now shows which `$` nouns the hook adds, which it withholds and which it replaces.